Uploads from a video-processing agent to cloud storage are all rejected, although the host lists are correct and the secret is valid. The storage client signs each request with AWS SigV4, and the secret sits in a Claude Managed Agents vault as an `environment_variable` credential.

This pairing doesn't work. The sandbox holds only an opaque placeholder, and the real secret replaces that string at egress, once the request has left. A client that computes a request signature from the secret does its computation inside the sandbox, so it signs with the placeholder, and the service rejects the request. SigV4 is one example; the same holds for any signature computed from the secret.

A custom tool suits cases where vault credentials don't fit. The agent emits `agent.custom_tool_use`; the developer's application checks its `evaluated_permission`, performs the signed upload with the secret it already holds if the call is allowed, and replies with `user.custom_tool_result`.